**Q: New tool vs. updated tool mid-chat: two different block types?**

No, one shape handles both. Under the Claude API beta `inline-tools-2026-09-15`, you append a `role: "system"` message holding a `tool_addition` block. Its `tool` field is an object of type `tool_definition`, and `definition` contains the full entry you would otherwise put in `tools`: name, description and `input_schema`.

```json
{
  "role": "system",
  "content": [
    {
      "type": "tool_addition",
      "tool": {
        "type": "tool_definition",
        "definition": {
          "name": "find_recipe",
          "description": "Search recipes by ingredient.",
          "input_schema": {
            "type": "object",
            "properties": {"ingredient": {"type": "string"}}
          }
        }
      }
    }
  ]
}
```

If no tool is called `find_recipe` yet, this message adds it. If one exists and its description or schema has changed, send the same form with the complete new entry. The `tools` array itself stays as the first request sent it.